A quarter turn clockwise on a PDF page is applied before the page is handed to a writer, using pypdf's `page.rotate(90)`. Finding a document's title, author, subject or creator is a matter of reading the attributes `title`, `author`, `subject` and `creator` from `reader.metadata` on a `PdfReader`. Both operations appear among the pypdf basics in the `pdf` skill of the research-agent demo in anthropics/claude-agent-sdk-demos.

```python
reader = PdfReader("input.pdf")
writer = PdfWriter()

page = reader.pages[0]
page.rotate(90)  # Rotate 90 degrees clockwise
writer.add_page(page)

with open("rotated.pdf", "wb") as output:
    writer.write(output)
```

```python
meta = reader.metadata
print(f"Author: {meta.author}")
```